A screen reader user who has attached to a Claude Code background session, through agent view or `claude attach`, lands on the terminal's alternate screen and has no native scrollback there. Leaving depends on where the focus is. With nothing typed at the prompt, press Left Arrow. When a dialog holds the focus instead, the way back is Ctrl+Z.